`Attachment.kind` names the type of an artifact in hillclimb state schema v2, which defines the `state.json` behind the claude-api skill's eval reports. The union has nine members, and the field is optional: with no `kind`, the type is inferred from `ref`, the string that locates the artifact.

```ts
kind?: "image" | "svg" | "html" | "pdf" | "json" | "text" | "code"
     | "file" | "url"
```